Claude for Intune is the managed version of Claude for iOS, and it is for Enterprise plans. It differs from the regular app in who may control updates. A person using Claude for iOS can update manually through the App Store, while a person whose organization installed Claude for Intune through Intune gets updates when the organization's IT team decides.